**Architecture review tomorrow. Give me the list of Claude Managed Agents features that I should strike from a design targeting Amazon Bedrock.**

On Amazon Bedrock, where Claude Managed Agents is in beta, these are not available:

- Credential vaults
- Dreams
- Dynamic workflows
- Fast mode
- GitHub repository resources
- Session outcomes
- Webhook notifications

For multiagent orchestration, only the `coordinator` type works, so remove `multiagent_20261001` and advisors too.

Three further gaps have substitutes: the model ID's prefix replaces the inference geo setting, Amazon EventBridge Scheduler replaces scheduled deployments, and tracking each session's `usage` field replaces session budgets. Web search and web fetch in the agent toolset, the environments API, the Skills API and the Files API are absent as well.